A consultancy sells a meeting-notes summarizer to customers who are all on AWS, though they reach Claude in three different ways. The lead developer wants one default model for which declined requests get a second try on every route.

Client-side fallback supplies the second try. It is beta SDK middleware for the Messages API that passes a refused request to the next model in a list. Its model coverage on AWS differs by route:

| Platform | Models supported |
| --- | --- |
| Amazon Bedrock | 8 |
| Amazon Bedrock (bedrock-runtime) | 11 |
| Claude Platform on AWS | 9 |

Six models appear on all three lists: Claude Fable 5.1, Claude Fable 5, Claude Opus 5.5, Claude Opus 5, Claude Sonnet 5.5, and Claude Haiku 5.5. Choosing the default from those six keeps the feature supported for every customer. Any other model needs a check against each platform's list.